A data analyst maintains a Python script that tags survey responses for a market-research agency. The agency wants the script to call Claude through Microsoft Foundry, and the analyst has spent ten minutes hunting for a separate Foundry package to add to `requirements.txt`.

In Python, she does not need one. Anthropic's client SDKs support Claude in Microsoft Foundry through either a platform-specific package or a client class, depending on the language, and for Python the support comes with the main `anthropic` package:

```bash
pip install -U "anthropic"
```

A second package matters only if the script authenticates with Microsoft Entra ID. In that case she also installs the Azure Identity library:

```bash
pip install azure-identity
```

Other languages differ: TypeScript and C#, for example, each have a dedicated Foundry package.